**Decision guide: SDK or manual WebSocket for Zoom RTMS**

Developers who ingest live media through Zoom Realtime Media Streams (RTMS) can use the SDK or implement the WebSocket protocol by hand. The `zoom-rtms` skill in the partner-built Zoom Plugin (anthropics/knowledge-work-plugins repository) marks this choice as the decision point.

*What either approach has to cover.* RTMS does not run over a single socket. A Signaling WebSocket handles authentication, control and heartbeats, while a separate Media WebSocket delivers audio, video, transcript, chat and screen share.

*How the skill compares the approaches.*

| Question | SDK | Manual |
|---|---|---|
| What does it offer? | It handles WebSocket complexity | Full protocol control |
| How does reconnection work? | Automatic | Do it yourself |
| How much code is needed? | Less | More |
| What is it best for? | Most use cases | Custom requirements |

*Choose the SDK* if the project is a typical one and speed matters. The skill points to its SDK Quickstart (`examples/sdk-quickstart.md`) as the fastest path.

*Choose the manual approach* if custom requirements call for full control of the protocol, and accept that the reconnection logic is yours to write. The matching guide is Manual WebSocket (`examples/manual-websocket.md`).

*A limit to plan around.* According to the skill, RTMS permits just one connection per stream, and opening a new one kicks out the existing one. It advises tracking active sessions so that duplicate join attempts are prevented.

*Version basis.* The skill says its guidance rests on Zoom RTMS SDK v1.x and the official documentation as of 2026.